**Once another participant turns on their camera in a Zoom Video SDK session, their video just appears on my page, doesn't it?**

Don't count on it. The Zoom plugin's Video SDK runbook, in Anthropic's `knowledge-work-plugins` GitHub repository, says plainly: "Do not assume remote video auto-renders." The rendering pattern it asks for is an event-driven attach/detach flow for participant video, in which your app attaches and detaches each participant's video in response to events. That flow should handle two kinds of change: users joining or leaving, and peer video state changes. Confirming this pattern is one of the runbook's preflight checks before deeper debugging.